A warehouse inventory agent strips all of Claude's reasoning from the history before each request to keep payloads small. The cleanup also runs in the middle of a task: Claude has just asked to look up a stock level, the app has fetched the number, and it is about to send the answer back.

That moment calls for an exception. The Claude API generally permits leaving thinking blocks (the model's reasoning from earlier turns) out of a conversation history, including all of them. However, an assistant turn whose `tool_use` block still awaits its `tool_result` should keep its thinking. Here `tool_use` is Claude's request to run the stock lookup and `tool_result` is the app's reply. The developer changes the cleanup to detect an assistant turn with a pending tool call and to leave that turn's thinking blocks in place while the result is still owed.